# Onboarding memo: three engineers, three machines

Three new hires need the Anthropic CLI (`ant`), the shell tool for the Claude API. Here is a suitable install route for each.

**Dana works in WSL and has no sudo rights.** The install script covers Linux, WSL and macOS and runs without sudo. It fetches the latest release:

```sh
curl -fsSL https://platform.claude.com/install/ant.sh | sh
```

To upgrade later, Dana repeats the same command. To hold a specific version, she ends it with `sh -s X.Y.Z`.

**Miguel manages his Mac with Homebrew.** The script would work for him too, but he prefers the tap:

```sh
brew install anthropics/tap/ant
```

**Priya builds her tools from source.** She needs Go 1.26.11+:

```sh
go install github.com/anthropics/anthropic-cli/v2/cmd/ant@latest
```

## Pointing `ant` at a cloud platform

Dana's project runs on Amazon Bedrock. She sets `ANTHROPIC_BEDROCK_REGION` or passes `--bedrock-region`, and if she pins a version it must be 2.15.0 or later.

Priya's project uses Microsoft Foundry, which `ant` can select from 2.6.0 onward. She has three ways to select it: `ANTHROPIC_FOUNDRY_API_KEY`, `ANTHROPIC_FOUNDRY_AUTH_TOKEN` or `--foundry-resource`. Exporting only `ANTHROPIC_FOUNDRY_RESOURCE` would leave Foundry unselected, even though the name resembles the flag.

Both should look for older credentials in their shells. The CLI uses the first credential source it matches, `ANTHROPIC_API_KEY` is checked before either platform, and Foundry is checked before Bedrock.